**My query() call in the TypeScript Agent SDK takes one prompt string. How do I get a second user turn in there?**

Restructure the call so that `prompt` receives an input generator. With `query()`, the V1 interface, you write an `async function*` that yields user message objects:

```typescript
import { query } from "@anthropic-ai/claude-agent-sdk";

async function* createInputStream() {
  yield {
    type: "user",
    session_id: "",
    message: { role: "user", content: [{ type: "text", text: "What is 5 + 3?" }] },
    parent_tool_use_id: null
  };
  yield {
    type: "user",
    session_id: "",
    message: { role: "user", content: [{ type: "text", text: "Multiply by 2" }] },
    parent_tool_use_id: null
  };
}

const q = query({
  prompt: createInputStream(),
  options: { model: "claude-opus-4-7" }
});
```

Timing is your responsibility: your code must coordinate when the next message is yielded. Read the replies with `for await (const msg of q)`.